**Q: I assumed I'd write an instance method on my `MCP::Tool` subclass that takes one params hash. Is that how the Ruby SDK runs tools?**

Not quite. In the Ruby SDK for the Model Context Protocol (MCP), a tool's logic goes in a class method named `call`, defined inside `class << self`. The properties from the tool's `input_schema` arrive as keyword arguments, followed by `server_context: nil`. A tool whose input is `state` looks like this:

```ruby
class << self
  def call(state:, server_context: nil)
    state_code = state.upcase
    # fetch data and build the response
  end
end
```

A forecast tool with `latitude` and `longitude` inputs uses `def call(latitude:, longitude:, server_context: nil)`. The keyword names match the schema's property names, and the method returns an `MCP::Tool::Response`.